Fragments are all that the new hire at a ferry-timetable app has inherited: a line naming the agent, a line naming where it runs, and a sticky note reading "max $25 per run". She wants one block of Rust that starts a run from beginning to end.

A run is a session in Claude Managed Agents (beta). The Anthropic Rust SDK starts one with async tools enabled and a $25.00 cap like this:

```rust
let cap = BetaMonetaryAmount::builder().amount("2500").currency(BetaCurrency::Usd).build();
let params = SessionCreateParams::builder()
    .agent(&agent_id)
    .environment_id(&environment_id)
    .build()
    .async_tools(BetaManagedAgentsSessionAsyncToolsParams::enabled())
    .budget(BetaManagedAgentsBudget::limit(cap));
let session = client.beta().sessions().create(params).await?;
```

The amount is in cents, which is why $25.00 is written "2500". The agent and environment IDs go in before `.build()`; async tools and the budget are chained after it. The cap has to be present at this point, since a budget can't be added once the session exists. Methods under `client.beta()` add their beta header themselves.